**File count, uncompressed size and marketplace capacity**

Capacity limits in the Plugins API (Claude Enterprise only) work at two levels. One upload, for a new plugin or a new version, may contain up to 5,000 files that total no more than 200 MB uncompressed. One marketplace may contain up to 1,000 plugins, and that figure includes plugins that the API does not list. Anthropic can raise two of these limits, the 5,000 files and the 1,000 plugins.